**If I set an admin area to "Can view" on a Claude Enterprise custom role, does the person get some trimmed-down summary, or the real settings screens?**

They get the real screens. A member with "Can view" sees the same pages and settings as a member who can manage that area. The difference is that every control is disabled or displayed as read-only, so they can inspect the configuration but can't alter it.

This level suits compliance reviewers, finance auditors, security teams and anyone else who needs visibility without the ability to make changes. A finance auditor, for instance, could hold a role with Billing set to "Can view." You choose the level per area on the role's Permissions tab under Organization settings > Roles.